**Two gaps in a startup's Go service**

The founder of a small tutoring startup has two items on his list. He wants his Go code to state how fast a Claude request should be served and to see that reported in the response. He also wants his budget page to show the spending ceiling that comes with his Console organization's tier, a number he currently types in by hand.

Version 1.82.0 of the Anthropic Go SDK (2026-10-15) covered both. It added the `speed` parameter and `usage.speed` to Messages, so he sets `speed` on the request and reads `usage.speed` from the response's usage data.

The same release returned a Console organization's usage-tier spend cap as a spend limit. That spend limit is read-only: his budget page can display it but should not offer a control for editing it.